**Q: My Sentry triage deployment on Claude Managed Agents uses `0 9 * * 1-5` in `America/New_York`. Am I right that it stays at 9 AM local when the clocks change?**

Yes. In the Sentry triage quickstart (`managed-agents/sentry` in anthropics/claude-quickstarts), the deployment's cron schedule follows wall-clock time, so that expression fires at 9:00 AM Eastern regardless of daylight saving time (DST). The edge cases fall in the early morning hours. A time that doesn't exist on spring-forward day is skipped, and a time that occurs twice on fall-back day fires twice. If a skipped or doubled run matters to you, schedule outside 1-3 AM local time or use UTC.